**A conversation about a Claude API-style gateway and self-hosted Claude Managed Agents**

**Priya:** Our model gateway takes the same requests as the Claude API. Can the self-hosted Claude Managed Agents server stay on the default `anthropic` provider?

**Tomás:** Only if the gateway also uses one long-lived credential and none of three complications applies. Does it take short-lived tokens, want the credential in another header, or have its own model IDs?

**Priya:** It calls Opus `corp-claude-opus`.

**Tomás:** Then set `inference.provider` to `gateway` and choose the `anthropic-messages` format. The two other formats, `bedrock-invoke` and `vertex-raw-predict`, are for gateways that accept Amazon Bedrock's InvokeModel requests or Google Cloud's `rawPredict` requests. Your `gateway` block would be this, next to a `credentials` block:

```yaml
inference:
  gateway:
    url: "https://llm-gateway.example.com/v1/messages"
    format: anthropic-messages
    model_map:
      claude-opus-5-6: "corp-claude-opus"
```

**Priya:** There's no `{model}` in that URL.

**Tomás:** This format takes the whole Messages route without it.

**Priya:** Can I restart now?

**Tomás:** Check the gateway first. It should forward the entire `anthropic-beta` header and the `thinking.block_binding` field in Claude API requests. It should relay streamed replies as they arrive, or long replies can fail. Under the `gateway` provider it may add one `cache_control` breakpoint at most. Under the default provider it may add none, and exceeding the limit can make some turns fail.

**Priya:** Does forwarding alone preserve earlier thinking?

**Tomás:** With this format you also set `inference.thinking_binding` to `true`. Verify the forwarding before you do, because turns can fail without it.